A news aggregator writes short article summaries, and its output cap and monthly spending forecast were both tuned on Claude Haiku 4.5. The team is about to move to Claude Haiku 5.5 and intends to carry the old figures over unchanged.

Those figures need a fresh look. Claude Haiku 5.5 uses a newer tokenizer, under which the same text counts as approximately 30 percent more tokens than on Claude Haiku 4.5. The migration has three token-related steps: recount the prompts, revisit `max_tokens` (the cap on a response's tokens), and redo the cost estimates from the new counts.

Existing `max_tokens` values remain valid on Claude Haiku 5.5, but valid doesn't mean sufficient. Thinking tokens also count toward the cap, and adaptive thinking is on by default, so a small limit can stop a response after a `thinking` block and before any summary text appears.